**Q: Which project took the Managed Agents prize, and what problem does it address?**

ARIA, short for Adaptive Runtime Intelligence, won Best Use of Claude Managed Agents at the Built with Opus 4.7 Claude Code hackathon. Idriss Benguezzou and Adam Hnaien built it for factory maintenance. Most factories have a veteran technician who can tell from the sound alone that a machine is about to break. ARIA turns an experienced maintenance engineer's instincts into an AI system that is affordable and fast to set up. It continuously watches factory machines and generates custom diagnostics and repair plans the moment trouble appears.